One engineer on a lab-notebook assistant for biologists stored a single switch in a shared config service to control whether declined requests go to a second Claude model. Each service caches the value at startup. Weeks later, some users see empty answers, and the logs hold no exceptions.

The empty answers fit the pattern of classifier refusals on the Claude API, which return HTTP 200 with `stop_reason` set to `refusal`. The remedy for a refusal is fallback, a resend of the request to another model. A shared flag or a cached setting can drift, and when it does, a request goes out uncovered without any error being raised. The better design sets fallback on the request itself. For this team, that means specifying fallback in the code that builds each request, so that coverage no longer depends on a value cached somewhere else.